**Is what I made in Cowork the same kind of thing my colleagues make?**

A shop owner who handles her own customer service asked Claude Cowork to draw up a return label request. The result appeared as an artifact, which is the name Claude gives to such a piece of finished work. She wondered whether it was an early or special version that would behave differently from what friends produce in other parts of Claude.

It is neither. Anthropic's changelog on claude.com carries an entry titled "Claude Cowork now makes standard artifacts." According to that entry, artifacts made in Claude Cowork work like any other artifact in Claude, and they are generally available. Whatever she knows about using artifacts elsewhere in Claude applies to the one from Cowork. One exception exists: organizations with customer-managed encryption keys, zero data retention, or a HIPAA-ready configuration keep using live artifacts.